**Q: Our self-hosted Claude Managed Agents server ran with an encryption key for a few months. Can I drop the key now and let it store credentials in plain text?**

No. Once the database has ever had a key, the server needs one, even with `store.allow_unencrypted_credentials` (the setting that lets it start without `store.credentials_encryption_key`) set to `true`. Three other cases also require a key regardless of that setting: you run on Docker Compose, you set `git.allowed_hostnames`, or you store OAuth credentials without a secret manager.

Treat the existing key carefully. It encrypts the credentials stored in the PostgreSQL database, and if you lose or overwrite your only copy, the credentials that it encrypted are lost with it.